Data held in Databricks, Snowflake, BigQuery, PostgreSQL or S3 can be queried by Claude with spatial SQL when those databases and storage systems are connected. This capability comes from the Felt MCP (Model Context Protocol) server. The Claude marketplace listing for the Felt Maps plugin presents it as part of letting Claude carry out geospatial analysis end-to-end.